Choosing a Python on Windows 11 for flashing M5Stack devices can come down to predictability. Some newer machines may arrive with Python from the Microsoft Store, stored under `%LOCALAPPDATA%\Packages\PythonSoftwareFoundation.Python.*\`; it functions, though its PATH behavior is quirky. If the user can pick, this install is regarded as the more predictable one:

```
winget install Python.Python.3.13
```

That judgment comes from the cwc-makers plugin's m5-onboard skill, whose `detect.py` script also looks in the Store Python location.